**I've written plenty of WebSocket clients. Which incoming messages does the Zoom plugin's low-level RTMS example act on, and does it reconnect by itself?**

The signaling handler in that example, from Anthropic's knowledge-work-plugins repository, acts on two. On msg_type 2, the handshake response, it connects to the media server at `msg.media_server_url`. On msg_type 12, the keep-alive request, it replies with msg_type 13 and echoes the timestamp:

```javascript
switch (msg.msg_type) {
  case 2:  // Handshake response
    connectMediaServer(msg.media_server_url);
    break;
  case 12:  // Keep alive request
    signalingWs.send(JSON.stringify({ msg_type: 13, timestamp: msg.timestamp }));
    break;
}
```

It does not reconnect. The `close` handler only logs the code and reason, and that handler is where your app must add its own reconnection logic.